**Go/no-go gate before a trial of MCP tunnels on Claude Platform**

Answer four questions in order. A "no" at any gate has a specific next action.

**Gate 1: Is the problem one that a tunnel addresses?** MCP tunnels let Claude call an MCP server that is private. In the quickstart, Claude reaches a sample server at `https://echo.<your-tunnel-domain>/mcp` while no public port is listening. If you need Claude to reach a server under that condition, continue.

**Gate 2: Do you have access?** The feature is in research preview on Claude Platform. Without access, submit a request at https://claude.com/form/mcp-tunnels first.

**Gate 3: Is this a local test?** For local testing, the shortest path is Docker Compose with manual credential provisioning, and the quickstart takes that path. If the target is production, turn to the Deploy with Helm guide or the Deploy with Docker Compose guide instead.

**Gate 4: Are the three prerequisites in place?**

- Your role in the Claude Console can manage MCP tunnels.
- Docker and Docker Compose are installed on a machine that has outbound internet access.
- OpenSSL is at version 1.1.1 or later. It comes preinstalled on macOS and most Linux distributions. Windows users install it separately and need the `openssl` binary on their `PATH`.

**After four passes,** create the tunnel. Go to `platform.claude.com/workspaces/default/resources/mcp-tunnels` in the Console and check the sidebar's workspace picker, since a tunnel belongs to one workspace. Click **New tunnel** and supply a name. Do not turn on **Set up programmatic access**, because the credentials in this setup are provisioned by hand.